`service_tier="auto"` on a Claude Messages API request means: use Priority Tier capacity if it is available, and fall back to the organization's other capacity if it is not. Priority Tier is the legacy tier whose requests are prioritized over all others, and only organizations that already hold a capacity commitment have access to it. New commitments cannot be purchased. Because `"auto"` is the default, writing it out, as in this Anthropic Python SDK call, only makes the behavior explicit.

```python
client = anthropic.Anthropic()

message = client.messages.create(
    model="claude-opus-4-8",
    max_tokens=1024,
    messages=[{"role": "user", "content": "Hello, Claude!"}],
    service_tier="auto",
)
```